**Other HTTP 400 codes on Download File**

`claude_code_key_creator_not_member`, `cmek_key_disabled`, `cmek_key_network_blocked` and `organization_on_hold` are error codes that the Claude API's Download File endpoint (`GET /v1/files/{file_id}/content`) can return. All four come with HTTP status 400, the same status as `file_not_downloadable`. Each is delivered as the value of `error.details.error_code` in the body of the response.